**Q: Can Claude Code keep my work and personal accounts both signed in? I'm tired of logging out and back in.**

It can. Give each account its own configuration directory, and set the `CLAUDE_CONFIG_DIR` environment variable to the directory you want when you start `claude`:

```bash
CLAUDE_CONFIG_DIR=~/.claude-work claude
```

Every directory holds its own settings, session history, and claude.ai login or API key. One exception applies. Two Claude Console sign-ins made without an API key aren't kept apart by separate directories, because Claude Code stores that kind of sign-in outside the configuration directory. The approach works when each account uses a claude.ai login or an API key.